**Q: From what I gather, asset-comps prefers farming research out to subagents and has Claude do it solo only when there's no such tool. Have I got that right?**

That's right. The Research phase of the asset-comps skill, in Anthropic's anthropics/life-sciences repository, tells Claude to use a subagent tool for parallel research if one is available, spawning several subagents at once where the tooling allows. Running the same research itself is the fallback for when no such tool exists, and in that case Claude is to write the same markdown findings files in `<workdir>/waypoints/`. The skill leaves the division of work open: it may be organized by category, by threat level, by data source, or however makes sense for the landscape.